**Extending a print brand to digital with Claude**

Claude can extend a print brand to digital by digitizing existing print materials and developing new digital content. For example, it can create an HTML page that matches the aesthetic of a business card and flyer. On request, Claude also walks the user through deploying that page on Netlify or GitHub Pages.